Suppose Company A serves Claude to Company B, and Company B serves Claude to its own customers. The customers of Company B can't get Enterprise Frontier Safeguards (EFS) through Company A. This limit is part of offering EFS to customers, a beta capability that places safety data in a bucket the offering company or its customer holds. A customer's own customers fall outside what the offering company can provide.